**Q: Claude's memo says the company probably needs an extra safety study, adding 12–18 months and $40–50M. That's quoted from the filings, right?**

No. A finding like that is Claude's inference from cross-referencing two filings. In a worked biotech example, page 187 of the 10-K disclosed an FDA request for a 52-week cardiovascular safety assessment, and the 10-Q raised R&D guidance by $45M without explanation. The added study, its cost and the timeline slip were inferred from those passages, not quoted. Before acting, ask Claude:

```
Quote both passages, then walk through the inference step by step so I can check it against the filings.
```

Then open the 10-K to the cited page and the 10-Q's R&D guidance line, and confirm they say what the memo says.